**Claude Code skills: when to create one**

A Claude Code skill, a `SKILL.md` file of instructions, fits two situations. The first is when you keep pasting the same instructions, checklist or multi-step procedure into chat. The second is when a section of CLAUDE.md has grown into a procedure rather than a fact. Skills differ from CLAUDE.md content in how they load: a skill's body loads only when the skill is used, so long reference material costs almost nothing until you need it.